**Leaving no child processes behind after a timeout (Python)**

A build command that hangs may already have launched several other processes, and a timeout has to end those too. A Python application running commands for Claude's bash tool can start its shell with `start_new_session=True` in `subprocess.Popen`, which gives the shell its own process group. One signal can then reach the shell and each process the command spawned. The call that does this is `os.killpg`, followed immediately by a restart that swaps in a replacement session:

```python
os.killpg(session.process.pid, signal.SIGKILL)
session.restart()
```

`session.process.pid` is the process ID of the session's shell.